**Playwright route hook: covering what it misses**

A Playwright route hook (`context.route`) in a driver for Anthropic's beta browser toolset leaves service-worker requests, WebSocket handshakes and redirect hops unchecked. Block service workers, and check the other two with a hook that sees them. Anthropic's example URL policy check, `is_allowed()` (TypeScript: `isAllowed()`), permits only `about:blank` and listed hosts over `http` and `https`, so convert WebSocket schemes first. In Python:

```python
def websocket_allowed(url: str) -> bool:
    if url.startswith("wss://"):
        url = "https://" + url[len("wss://"):]
    elif url.startswith("ws://"):
        url = "http://" + url[len("ws://"):]
    return is_allowed(url)  # the URL policy's check
```